**The `agent:` parameter of `client.beta.sessions.create` (Ruby)**

`agent:` tells a new Claude Managed Agents session which existing agent to use. The Ruby SDK accepts the agent's ID directly or a typed hash holding `type`, `id` and `version`. In both examples, `agent` and `environment` are objects created earlier.

```ruby
# ID form
client.beta.sessions.create(agent: agent.id, environment_id: environment.id)

# Typed hash form
client.beta.sessions.create(
  agent: {type: "agent", id: agent.id, version: agent.version},
  environment_id: environment.id
)
```

The `type` value in the hash form is the string `"agent"`.